**We use Sign in with Google in Claude Desktop. Does that login carry over to Code sessions on remote machines over SSH?**

It depends on the service and the scopes. In Claude Desktop on 3P, `inferenceVertexOAuthClientId` is the key that enables Sign in with Google. With Claude Models on Google Cloud and its default OAuth scopes, Code sessions over SSH use that same sign-in.

On Vertex AI, or with scopes wider than the default, the token stays on the local computer. In that case each user signs in separately on every Linux or macOS host they connect to, by running this command there:

```bash
gcloud auth application-default login --no-launch-browser
```